**My script treats `cache_creation` as an integer and breaks on the Claude per-user usage report. What's in there?**

It's an object, not a number. In the legacy Get Per-User Token Usage response (`GET /v1/organizations/analytics/user_usage_report`, for Claude Enterprise organizations), `cache_creation` holds the input tokens used for cache creation, and the example response splits them into two fields:

```json
"cache_creation": {
  "ephemeral_1h_input_tokens": 0,
  "ephemeral_5m_input_tokens": 0
}
```

Read `ephemeral_1h_input_tokens` and `ephemeral_5m_input_tokens` individually. The neighboring fields `cache_read_input_tokens`, `uncached_input_tokens`, `output_tokens` and `total_tokens` are plain numbers, so `cache_creation` is the token field that needs separate handling in your parser.